**Q: I've just been put in charge of AI adoption at my company. Does Anthropic have any guidance on what I should actually be working on?**

Yes. Claude Academy has a short tutorial for leaders called "Building AI-fluent organizations," and it names three levers that drive organizational transformation with AI. The first is mindsets, meaning what people believe about AI. The second is skills, the AI-related abilities people can use on complex tasks. The third is access, meaning what people can use, from the models to the features that are switched on. The tutorial presents these levers as interconnected parts of one system, so a leader building a culture of AI fluency should plan for all three together instead of running them as separate projects.